**Reading activity records with the right key**

An engineer at a ticketing company builds an internal dashboard and wants it to show activity records from the organization where the team builds on the Claude API. He intends to reuse the administrative key that his scripts have relied on for a year.

The Compliance API reads records for audits, and in a Claude Console organization it exposes activity records through the Activity Feed. The credential is a Console Admin API key, the kind of key that manages the whole organization and that only admins create. Timing matters: a key created after the Compliance API is turned on can read activity records through it.

First the Compliance API is turned on, which happens once on the parent organization for every linked organization when there is a parent. An admin then creates a new Console Admin API key, and the dashboard uses that key.